A Bundle's instructions and a Slack channel's or workspace's own instructions are separate things in Claude Tag. The first belong to the Bundle, a named set of access such as connectors, repositories, plugins, credentials, and domains, and are shared wherever it is attached. The second are given to one channel or workspace by changing Claude Tag settings. Through the Claude Tag API (beta, Claude Enterprise organizations only), a Bundle update edits the first kind.